Unverified requests must be turned away before any business logic runs in a Python Flask app that receives Claude Managed Agents webhooks. The pattern below answers 400 with "invalid signature" when verification raises and an empty 204 once the event has been handled. Verification itself is the beta method `client.beta.webhooks.unwrap()`, given the raw body and headers.

```python
import anthropic
from flask import Flask, request

client = anthropic.Anthropic()
app = Flask(__name__)


@app.route("/webhook", methods=["POST"])
def webhook():
    try:
        event = client.beta.webhooks.unwrap(
            request.get_data(as_text=True),
            headers=dict(request.headers),
        )
    except Exception:
        return "invalid signature", 400

    # act on event.data
    return "", 204
```